**What does the tunnel client tell Anthropic about our deployment when it connects? We use MCP tunnels in Claude Enterprise.**

At connection time, the tunnel client (the component in your network that opens the outbound connection) sends Anthropic this data:

- The tunnel ID
- The names you gave your routes, such as `docs`
- The version of the tunnel client and the version of the proxy
- The chart version, if you deploy with Helm

A route is the path along which your proxy forwards a request to an MCP server's internal host and port. Route names are the item on this list that you choose yourself, so pick them knowing that Anthropic receives them.